# A conversation about a research agent that stopped researching

Two engineers were looking at an agent on a newly installed self-hosted Claude Managed Agents server.

**Mara:** The agent saved without complaint and uses the default toolset, yet it never looks anything up online.

**Jonas:** Web tools are off after installation until someone sets them up on the server. An agent with the default toolset simply runs without them, and no error comes back.

**Mara:** Would I ever see a failure?

**Jonas:** You would if the agent named a web tool and left that tool on. The server won't save that agent before setup.

**Mara:** What else starts out off?

**Jonas:** MCP servers, Git repositories, environment variable credentials, and the Files API. Without their settings, you can't save an agent that names an MCP server, create a session with a `github_repository` resource, create an `environment_variable` credential, or upload a file. Set up whichever ones we use before creating the agents.

**Mara:** Once the Files API is on, can the agent read our uploaded papers?

**Jonas:** That depends on the deployment. Workers that we start ourselves don't get files. On Kubernetes, sandboxes get them only after we turn on copying as well. Clients can't download uploads even after setup.

**Mara:** One session from yesterday is stuck too, with nothing logged as an error.

**Jonas:** Check whether a worker was polling its environment. A self-hosted server lets a session start with no worker, and the session stalls at the first call that needs one.

**Mara:** Could a web or MCP call be the one that's waiting?

**Jonas:** Not for lack of a worker, because MCP and web tools don't need one. Keep a worker polling each environment for the other calls.